# Worked example: making ShellCheck available in every Claude Code cloud session

A developer on a Team plan wants Claude to lint shell scripts with ShellCheck in Claude Code cloud sessions. (Cloud sessions are also available on Pro, Max, and Ultra, and for Enterprise seats that include Claude Code.) ShellCheck isn't among the pre-installed tools.

**First attempt.** She asks Claude to install it mid-session. That is allowed, but an install made this way doesn't carry over, so her next session lacks the tool.

**The lasting fix.** Packages that aren't pre-installed belong in the setup script of the cloud environment, the configuration that her sessions run in. This Bash script executes when a new cloud session starts, ahead of the Claude Code launch, and its purpose is to install dependencies, configure tools, or fetch what the session needs. Because it runs as root on Ubuntu 24.04, `apt install` works:

```bash
#!/bin/bash
apt update && apt install -y shellcheck
```

**Entering it.** She edits her own environment and selects the **Setup script** row. A box opens, where she can type or paste the two lines. Had she kept them in a file such as `setup.sh`, she could select **Choose file**, which replaces the box's contents with the text of a file up to 64 KB. She finishes with **Save changes**; on a new environment the button is **Add environment**.

**Checking network access.** Package installs must reach a registry. The default **Limited** level with **Allow package managers** checked covers common package registries, among them npm, PyPI, RubyGems, and crates.io. Under **None**, registry installs fail unless they use a network secret, which is a stored key or token for a host.